**Q: I'd love one persona I can reuse across a bunch of different repos with the Claude Agent SDK, ideally without losing Claude Code's safety rules. What fits?**

An output style. Output styles are saved as files, reusable across projects, and managed through the CLI and those files. They have user or project scope, and you can put them under version control.

An output style makes additions to Claude's instructions and can also omit the coding instructions. It still preserves the tool guidance and built-in safety of the `claude_code` preset, the system prompt that the Claude Code CLI uses. CLAUDE.md is reusable only per project, and both code-based options (`systemPrompt` with `append`, or a custom `systemPrompt`) last only for the session.